The ai-governance-legal plugin (anthropics/claude-for-legal) keeps its configuration in a plain text file that users can read and edit directly: `~/.claude/plugins/config/claude-for-legal/ai-governance-legal/CLAUDE.md`. Three commands also change it. The first runs a full re-interview, the second re-checks what is connected, and the third re-interviews one part.

```
/ai-governance-legal:cold-start-interview --redo
/ai-governance-legal:cold-start-interview --check-integrations
/cold-start-interview --redo <section>
```

After first setup, the parts most often adjusted are the use case registry and red lines, vendor AI review red lines, and the regulatory regimes in scope.